**Q: I haven't configured any permissions on my runner, yet sessions run shell commands without asking. Where do those rules come from?**

A: They come from Anthropic's control plane. In a Claude Code self-hosted environment, a public beta feature on Team and Enterprise plans that runs cloud sessions on your infrastructure, the control plane sends each session's tool list and permission rules along with the work payload. The default configuration pre-approves routine tool calls, and `Bash` is among them, which explains what you're seeing. In Accept edits mode, Claude can also make most file edits in most cloud sessions without asking. A call that nothing pre-approves still prompts through the session UI. Since routine `Bash` network requests need no human approval, your network boundary is what limits where they can reach.